**`ownedSession()` in `src/managed-agents.ts`**

`ownedSession()` is the gate that every session-touching route passes through in the Chat SDK × Claude Managed Agents quickstart (anthropics/claude-quickstarts). It lives in `src/managed-agents.ts` and checks the conversation ID sent by the client, which is a Managed Agents session ID. The ID must look like an ID, resolve, belong to the quickstart's agent, and not be archived. When the check fails, `/api/history` returns 404 and `runTurn` refuses the turn. The quickstart advises anyone forking it to keep this function in the path of anything that takes a conversation ID from a client.